# Choosing How an MCP Client Connects to an MCP Server

In the Model Context Protocol (MCP), an MCP server provides tools, and an MCP client inside your application server talks to that MCP server on the application's behalf. The method the two use to communicate is called the transport. Because MCP is transport agnostic, you have a choice: the protocol allows client and server to use different communication methods.

**When both run on one machine.** This is the most common arrangement. The MCP client and the MCP server live on the same computer and exchange messages through standard input/output. A typical case is an application server that holds the MCP client and talks in both directions, over standard input/output, with a GitHub MCP server running locally.

**When you want a network connection.** Standard input/output is not the only option. An MCP client and an MCP server can also connect over:

- HTTP
- WebSockets
- various other network protocols

The GitHub example works this way too. The application server still contains the MCP client, and the client communicates in both directions with an MCP server for GitHub over WebSockets.

| Situation | Transport |
|---|---|
| Client and server on the same machine (most common) | Standard input/output |
| Client and server connected by a network protocol | HTTP, WebSockets or another network protocol |

**What stays with the client.** In either arrangement, passing messages and following the protocol are the MCP client's responsibility. Your application goes to the client when it needs an external tool or service, and the client hides the complexity of communicating with the MCP server, which leaves your own effort free for application logic.